Performance plus trust was the balance that decided one healthcare company's choice of Claude. Its chief executive tied the decision to how strong the model is and to a reputation for responsible AI, and called the combination a decisive factor. The company is Elation Health, and the explanation, published on claude.com/solutions/healthcare, comes from CEO and co-founder Kyna Fong.